In a spreadsheet add-in, Claude fills a sheet by calling a tool whose argument is a large table of rows. Users complain about the wait before rows begin to show, and the developer has covered the gap with a spinner.

The feature aimed at that delay on Claude Platform is fine-grained tool streaming. It streams tool input JSON without server-side buffering, which lowers latency. Tool input is the set of arguments that Claude writes for a tool call. In a Messages API stream it travels as `content_block_delta` events of type `input_json_delta`, each with a `partial_json` fragment:

```sse
event: content_block_delta
data: {"type":"content_block_delta","index":1,"delta":{"type":"input_json_delta","partial_json":"{\"query"}}
```

Because the server isn't holding that JSON back, the add-in receives the table's contents sooner. One recovery limit remains: if the stream is interrupted inside a `tool_use` block, that block can't be partially recovered.